A finance analyst at a furniture company wants to know which records Claude could actually look at before he starts asking it questions about the business. He also wonders where those records would originate.

With the Pipe17 connector from the Claude marketplace, Claude reads the orders, shipments, fulfillments, inventory, products, customers, locations, integrations, routing rules, automations and exceptions in the user's Pipe17 account. Pipe17, which its listing calls the connected OMS (order management system) for brands and 3PLs, gets that data from the systems a company connects to it: sales channels, ERPs, warehouses and 3PLs (third-party logistics providers). If the furniture company has linked its online store, its ERP and an outside warehouse to Pipe17, the order and stock records from those systems are what Claude reads through the connector.